**Q: Our organization has Zero Data Retention with Anthropic, so Claude Managed Agents sessions leave nothing behind, right?**

No. Claude Managed Agents (beta) is not eligible for Zero Data Retention (ZDR). The single exception is self-hosted Managed Agents under Legacy ZDR. Self-hosted Managed Agents means running the whole service on your own infrastructure, where you store the data yourself.

The reason is that a session, meaning a running agent instance working on a task, is a stateful resource. Conversation history, sandbox state and outputs are stored server-side, and a transcript persists until you delete it. You can delete sessions through the API at any time, and uploaded files are deleted separately.